Tool Runner is the SDK component that spares Claude API developers from hand-writing parallel tool call handling. It processes responses in which Claude makes multiple tool calls and formats the results to send back. Most applications are advised to use it. Manual handling is the alternative for cases that need direct control over how the calls run, for example custom batching, ordering, or error handling.